# Who does what in computer use: Claude, the application and the environment

Three parties take part whenever Claude works on a desktop through the computer use tool, and the split between them explains most of the developer's duties.

Claude chooses the actions. With the Anthropic-defined toolset `computer_toolset_20260801`, it can ask for screenshots and for mouse and keyboard input, which is enough to operate a desktop autonomously. A request for an action is a `tool_use` block:

```json
{
  "type": "tool_use",
  "id": "toolu_017nJn3RgSCkTMwuZDb4uUov",
  "name": "screenshot",
  "toolset_name": "computer",
  "input": {}
}
```

Here `name` identifies the member tool and `toolset_name` marks it as part of computer use. A turn frequently contains more than one block, and such a group is a batch action.

The application carries the actions out. Computer use is a client toolset, meaning that the developer's code executes every call. The tool isn't currently available in Claude Managed Agents.

The environment, which the developer controls, is where the effects land. Screenshots and files are captured and kept there rather than by Anthropic. The tool is eligible for zero data retention (ZDR), with restrictions that apply to Covered Models.

Hardening that environment falls to the developer. A dedicated container or virtual machine with minimal privileges guards against direct system attacks and accidents, and a domain allowlist for internet access cuts exposure to malicious content. Computer use has risks that standard API features lack, heightened on the internet, so end users should be informed of them and give consent before a product enables the feature.